**Q: Pressed `f` in Claude Code `/usage`. Effort changed, but `/compact` never ran. Why?**

The wording at the end of each recommendation row decides what the `f` fix shortcut (v2.1.305 or later) does. Compare these two:

```text
40%  Switch from max to high effort · /effort high
30%  Compact before you step away · run /compact
```

The first finishes with an `/effort` command and has no `run` in front of it, so Claude Code executes it for you. The second finishes with `run` followed by a command, and `f` leaves such rows alone. Type `/compact` at the Claude Code prompt yourself. These rows belong to the plan usage breakdown on Pro, Max, Ultra, Team, and Enterprise plans.